A thin-looking quadrant on a company profile slide can be filled with insider ownership %, guidance versus consensus, recent contract wins and their dollar values, customer concentration, geographic revenue splits or segment breakdowns. Bullets themselves get denser by merging related facts, writing "$50B revenue" rather than "large revenue", comparing with an industry average, and stating year-over-year changes and percentages. Both sets of advice are in fsi-strip-profile, the strip profile skill of the investment-banking plugin in Anthropic's anthropics/financial-services repository.